A freelance developer has cloned an example project onto a fresh laptop and wants to know what to install before anything will work, and whether setup will create resources without asking her first.

For the webhook-demo in the `anthropics/claude-quickstarts` repository (`managed-agents/self-hosted-sandboxes/webhook-demo/`), she needs two tools: the `ant` CLI, version 2.0 or later, and `jq`. With both installed, she changes into the `webhook-demo/` directory and runs:

```sh
ant apply .
```

The command shows the plan first and creates the two resources only once she approves: the agent declared in `agents/webhook-demo.md` and the self-hosted environment declared in `environments/webhook-demo.yaml`. It then records their IDs in a lockfile, `claude-lock.json`. She uses `jq` afterwards to read the environment's ID out of that file for the provider she deploys.